**Making Claude forget a saved note in Slack**

Someone in a Slack channel can tell Claude to forget an entry, and Claude Tag drops it from what Claude reads, although earlier versions stay stored with the scope until the scope's data is deleted. Deleting a whole file is done in admin settings and is limited to Owners. From the **Channels** tab, the Owner opens the workspace's page, or the channel's page for a channel with its own memory, then chooses a file and selects **Delete** after opening **View memory files** from the **⋯** menu, if it's listed there.